An online candle seller uses Xero and gets payouts from Stripe and PayPal. The deposits already show up in her books from the bank, so she asks where checking them against the processors should begin.

Step 3 of the month-end-prep skill in Anthropic's small-business plugin fetches settlement reports for the same calendar month from whichever of PayPal, Square, Stripe or Shopify are connected. It checks the bank feed first. When a processor pays out through a bank feed, the payout is already a ledger line, so the question is whether it has been matched. The skill has Claude find unreconciled bank lines that name a processor and list them per processor as the action items, before doing any CSV match. The seller would see her unreconciled Stripe lines and PayPal lines listed separately.